`"pause_turn"` gets its own branch near the top of a Python manual streaming tool loop, ahead of any search for `tool_use` blocks. The Claude API returns this `stop_reason` when a server-side tool has hit its iteration limit. The branch stores the paused assistant turn and goes around again:

```python
if response.stop_reason == "pause_turn":
    messages.append({"role": "assistant", "content": response.content})
    continue
```

No user message with tool results is added. The next request carries the history plus the assistant content, and nothing else changes.